**Q:** I'm new to remote sessions. Claude Desktop listed my saved session on our server, but choosing it gives "That session's file is missing or didn't pass a safety check." Which file does it mean, and is it on my laptop or the server?

**A:** It's on the server. In a Claude Desktop SSH remote session, the file for a saved Claude Code session sits under `~/.claude/projects` on the host you connect to. The message `That session's file is missing or didn't pass a safety check.` gives you two things to verify there. First confirm that the file exists under that folder. Then look at who owns it and at its mode, meaning its permission bits.